**Troubleshooting Claude Enterprise: missing groups, members, and content**

These entries cover things that seem to be missing from a Claude Enterprise organization, which is the boundary around members, groups, settings, and data.

**Members can sign in, but the directory's groups don't appear in Claude.**
Check which provisioning path is on. With just-in-time (JIT) provisioning alone, groups don't sync from the directory. Admins have to create those groups by hand and keep maintaining them. Directory sync (SCIM) is the path that brings group memberships over.

**A new hire isn't listed as a member yet.**
Under JIT provisioning this is expected until the person's first sign-in, since that sign-in is what creates the member. SCIM works differently: it pushes members, along with their group memberships, from the directory ahead of time. Both paths run through the company's identity provider.

**A project built by another business unit can't be reached.**
Find out whether the two units are in different organizations. Organizations don't share content, so projects, conversations, artifacts, and custom skills made in one aren't reachable from another.

**A setting changed by an admin has no effect for some employees.**
The same boundary may be the cause. Organization settings apply only in the organization where they are set, and they don't carry into another one. For very large deployments, a linked parent/child organization structure softens parts of the separation between organizations.